**Background processes started by a Claude Code hook**

A Claude Code hook can launch a long-running program, such as a dev server, and leave it running while the session continues. The hook's script or shell-form command needs to run the program in the background and redirect both stdout and stderr. This Bash command sends the two streams to a file:

```bash
npm run dev > dev-server.log 2>&1 &
```

If the streams are not redirected, a hook that isn't async takes up to 10 seconds to finish after its own process exits.